Three studios want a game-dialogue tool, which serves Claude through Amazon Bedrock, to keep their retained prompts and responses in customer-controlled storage. The tool's lead developer plans one identical script run for all three, with storage sorted out afterward.

Enterprise Frontier Safeguards (EFS) provides that storage arrangement for the models it covers, but the plan has the order wrong. The tool's maker is the platform, and each studio is an end customer. Onboarding is repeated separately for every end customer who uses EFS, and it begins only after that customer's S3 bucket and KMS key have been chosen or set up.

She also needs to sort the studios first. If one already has a user profile, buys API access from the platform, or serves Claude to its own customers, Anthropic's guidance on other kinds of end customer has to be read before the standard steps.